**Finding which policy is broken on a mixed fleet**

Mei supports both Windows and Mac users, and her organization delivers Claude Code policy in several ways. Tickets say Claude Code won't start with `Managed settings document could not be parsed as a JSON object`, and she needs to know where to look.

The text before that message names the failed source of managed settings, the organization's deployed policy. It is one of these:

* The path of `managed-settings.json`, such as `/Library/Application Support/ClaudeCode/managed-settings.json`, or the path of a drop-in file under `managed-settings.d`
* The macOS managed preferences profile, shown as `per-user managed preferences` or `device-level managed preferences`
* The Windows registry value, shown as `Registry: HKLM\SOFTWARE\Policies\ClaudeCode\Settings`

Mei asks each user for the whole line. She then fixes the named document so it parses as a JSON object, or removes that file, profile, or registry value.